When a team wants Claude to have its skills, hooks, or MCP servers while working in Slack, those components arrive packaged in plugins that get loaded into Claude's sessions. One thing that does this loading is a Claude Tag Bundle, which also supplies tools to Claude in whichever Slack channels and workspaces it has been attached to. Its plugin list can be read and changed with the beta Claude Tag API, offered only to Claude Enterprise organizations.